# Design note: who decides what for MCP extensions

SEP-2133, the Model Context Protocol (MCP) proposal created on 2025-01-21, divides authority over extensions (optional additions beyond the core protocol) among several groups. The SEP is Final and describes the design as accepted; the current specification is authoritative for anything changed since.

**During incubation.** An experimental extension, one being prototyped before official acceptance, MUST be tied to a Working Group or Interest Group. The maintainers of that group handle daily governance. Core maintainers oversee the repository and can archive or remove it.

**At creation.** An official extension begins as a SEP in the main MCP repository, written to the standard SEP guidelines under a type that SEP-2133 introduced, Extensions Track. It passes through the same review and acceptance process as a Standards Track SEP while being marked as an extension, not a core addition. Ownership is fixed here: the SEP must identify the responsible Working Group and Extension Maintainers.

**After acceptance.** Further changes need no Core Maintainer review. The extension repository maintainers review and accept them and SHOULD coordinate through the relevant working groups. Because extensions are independent of the core protocol, updates can ship at any time, provided the design accounts for backwards compatibility, which is a MUST.

**On promotion.** Moving an extension into the core protocol is optional and SHOULD go through a Standards Track SEP with separate core maintainer review. Some extensions, such as industry-specific ones, may never move.

**In SDKs.** SDK maintainers have full autonomy. They alone implement and maintain the extensions they choose, may decline any extension or contribution, and can reach 100% protocol conformance without extension support. SEP-2133 said the same of the then-upcoming SDK conformance tiers.